**Docker and hosting decisions in the Aqua plugin**

Will the app run in Docker? Where will it be hosted, and how? The Aqua plugin, listed in the Claude marketplace, settles these questions at stage 2 of its staged workflow, AQUA. Access to the hosting accounts is gathered during that same stage. The listing labels the stage "containerization and deployment setup", and the component that performs it is `aqua-deploy`.